# Design review: workspace setup job on the Claude Admin API

**Proposal.** A job configures workspaces in a Claude Console organization. The author plans to use a Console Admin API key and to have an admin turn on **Allow API keys to perform sensitive actions**, the setting that lets keys send requests otherwise reserved for access tokens. The job sends these requests, each under `https://api.anthropic.com/v1/organizations`:

```
POST /workspaces/{workspace_id}
POST /telemetry_destinations/{destination_id}/workspaces/{workspace_id}
POST /providers/google/projects/{project_number}/data_controls
```

The first request carries `inference_data_privacy`.

**Comment 1: the chosen key can't send any of the three.** Using `inference_data_privacy` sets a workspace's External Storage or human review. The second request changes which workspaces an OpenTelemetry destination covers. The third sets encryption keys or buckets for Claude Models on Google Cloud (Google managed). All three stay off limits to a Console Admin API key with the setting on, because that key isn't tied to a user or service account.

**Comment 2: the setting adds risk.** While it is on, a leaked key gives its finder the ability to perform sensitive actions. With a Console Admin API key, that person could send themselves an admin invitation, and they would remain after the key was deleted.

**Requested change.** Authenticate the job with an access token that has the `org:admin` scope. If the job's tooling takes only an API key, use a personal key or service account key scoped to the organization. That route still requires the setting, since every key type is blocked from sensitive actions without it.